**What does Anthropic's starter example for programmatic tool calling do? I want something to paste into Python and adapt.**

It asks claude-opus-5-6 to compare sales across three regions. Claude's code, running in a code execution container, queries the database multiple times and aggregates the results.

```python
client = anthropic.Anthropic()

response = client.messages.create(
    model="claude-opus-5-6",
    max_tokens=4096,
    messages=[
        {
            "role": "user",
            "content": "Query sales data for the West, East, and Central regions, then tell me which region had the highest revenue",
        }
    ],
    tools=[
        {"type": "code_execution_20260120", "name": "code_execution"},
        {
            "name": "query_database",
            "description": "Execute a SQL query against the sales database. Returns a list of rows as JSON objects.",
            "input_schema": {
                "type": "object",
                "properties": {
                    "sql": {"type": "string", "description": "SQL query to execute"}
                },
                "required": ["sql"],
            },
            "allowed_callers": ["code_execution_20260120"],
        },
    ],
)

print(response)
```

The `query_database` tool requires one string, `sql`, and its description states the output format. The response stops with `stop_reason: "tool_use"`; return the query result so the code can finish.